**One incident with Claude Tag, in sequence**

Claude Tag is Anthropic's name for Claude working in Slack as a teammate. The description of Anthropic's webinar "Claude Tag on-call: A new teammate in your incident channel" sets out a demonstration incident that unfolds as follows.

1. **An alert fires.** It lands in a Slack channel, and nobody types a prompt. The description credits a short instruction with making Claude act on its own.
2. **Claude gathers context.** It reads the logs, the repos (code repositories) and the runbooks (written operating procedures).
3. **A first read appears.** Claude posts its initial assessment, with likely causes.
4. **The fix is drafted.** Claude writes it up as a pull request, a proposed code change, and a person is the one who merges it.
5. **A responder arrives late.** Claude briefs that person on the incident.
6. **A postmortem draft is waiting.** A postmortem is the written review of an incident, and Claude has prepared a draft of it.

The later steps belong to a broader pattern that the webinar listed among its topics. Anthropic's description says that handoffs, incident summaries and postmortem drafts come out of the Slack thread in which Claude Tag works. After playing the incident through, the session was planned to rewind and show how Claude did each step.